A strategic account executive found out months late that her strongest supporter at a customer had taken a job elsewhere, and she doesn't want to miss such a move again. The `watchlist` skill in the Common Room plugin sweeps her accounts and champions for what changed since the last check: intent spikes, new people engaging, buyers who left and champions who moved to a new company.

When a champion moves, the skill scores the new company against her ICP (ideal customer profile). It ranks what to act on and hands the follow-up to research, outreach or Contact Actions, the plugin's skill for enrolling, listing or exporting contacts.

She can ask "What changed on my accounts" or "what should I work on today." The plugin's README also says the skill works well as a scheduled run.